A developer whose build breaks in VS Code's integrated terminal can leave the error message where it is and still ask Claude about it. Typing "why did my build fail?" is enough, with no pasted error. Anthropic gives that question as its example in a December 13, 2026 changelog entry, which cautions that some setups, including third-party providers or telemetry turned off, lack the feature. The place to ask is the chat panel in Claude's VS Code extension.